**Q: Which chat apps can I hook up to Claude Code, and what do I need installed first?**

Telegram, Discord and iMessage are included in the research preview of Claude Code channels. A channel is an MCP server that pushes events, such as chat messages, into your running session.

You install a channel as a plugin and configure it with your own credentials. For Telegram and Discord, that means a bot token that you create yourself. Each supported channel plugin requires Bun, so have it installed. Channels also need Anthropic authentication through claude.ai or a Console API key, they are not available on Amazon Bedrock, Google Cloud's Agent Platform or Microsoft Foundry, and Team and Enterprise organizations must explicitly enable them.